`anthropic_workspace_member` is a resource in the Anthropic Terraform provider, which is installed from the source address `anthropics/anthropic` and is public beta software. The resource represents one user's membership in a Workspace. Three arguments are required, all of them strings: `user_id` identifies the User, `workspace_id` identifies the Workspace, and `workspace_role` gives the member's role. Because the provider is in beta, breaking changes may require updates to a configuration.

```terraform
resource "anthropic_workspace_member" "example_workspace_member" {
  workspace_id   = anthropic_workspace.example_workspace.id
  user_id        = "user_01WxYzAbCdEfGhJkMnPqRsTu"
  workspace_role = "workspace_admin"
}
```